**`dotnet add package Anthropic`**

The command `dotnet add package Anthropic` installs the Anthropic SDK for C#, the library that gives C# applications access to the Claude API.

```bash
dotnet add package Anthropic
```

It adds the NuGet package named `Anthropic`, which is the official SDK as of version 10 and later. The SDK requires .NET Standard 2.0 or later.